The owner of an online yoga studio finds the details panel in her embedded Zoom classes cluttered. She asks her developer to hide the passcode and invite, then wonders aloud whether hiding the passcode also changes how the class is protected.

It does not. In the Component View of the Zoom Meeting SDK for Web (the npm view that uses `ZoomMtgEmbedded.createClient()`), the option `customize.meetingInfo` controls which meeting info fields are displayed: topic, MN, passcode and invite. The developer sets it inside the `customize` object passed at initialization:

```js
client.init({ customize: { ... } })
```

The Component View UI customization reference in the Zoom plugin, a partner-built Claude plugin in anthropics/knowledge-work-plugins, flags the limit as important. The option only affects what the SDK UI displays. The meeting's underlying security settings stay as they were, whichever fields are hidden.